**Q: I'm fairly new to all this, so bear with me. I assumed the Voyado Customer Engagement plugin for Claude was only for looking things up, where I ask a question and get an answer back. Is that all it does?**

No, asking questions is only one of the uses described. According to its Claude marketplace listing, the Voyado Customer Engagement plugin supports three kinds of work. You can ask questions about your Voyado Customer Engagement data, you can analyze performance, and you can build things from that data. For the last of these, the listing names three outputs: dashboards, summaries and briefs. In the listing's words: "Ask questions about your Voyado Customer Engagement data, analyze performance, and build dashboards, summaries, and briefs."